The Design plugin for Claude, listed in the Claude Marketplace, names six areas of design work that it covers. They are critique, design system management, UX writing, accessibility audits, research synthesis, and dev handoff. Its listing presents these six as the design workflows that the plugin is intended to accelerate.